A freelance developer named Tomás has adapted the email-agent demo from the Claude Agent SDK demos repository (anthropics/claude-agent-sdk-demos) for a small law office. His rule scripts sit in the right folder and mail arrives, yet after a server restart none of the scripts ever runs.

In the demo's listeners design, a listener is a TypeScript file in `agent/custom_scripts/listeners/` that exports a `config` and a `handler`. Constructing a `ListenersManager` does not read those files. Loading happens in the `initialize()` method of `EmailSyncService`:

```typescript
async initialize() {
  await this.listenersManager.loadAllListeners();
}
```

Tomás should call `initialize()` at startup, before the first sync. `loadAllListeners()` reads the `.ts` files in the listeners directory, ignores names that begin with an underscore, and skips any listener whose `config.enabled` is false. If a script still stays silent, those two conditions are worth checking.